**Q: What goes in `aud` on the JWT my server sends for Sign in with Claude?**

Use the value that the Claude Console gives you. After you choose an identity provider, set the token matching on the app's **Client authentication** tab, and click **Save**, the tab displays an **Expected audience**. If you haven't seen it yet, save the signed-JWT settings first.

Configure your identity provider to issue client assertions, the signed JWTs that authenticate your back end, with exactly that audience in the `aud` claim. Copy it from the tab without guessing or altering it. This holds for confidential clients that use signed JWTs in the beta for signing in with Claude.